**Bookkeeping approval and payment approval are different questions**

Recording bills in a ledger such as QuickBooks is one decision, and paying some of them out of a bank account on a chosen day is another. Anthropic's Small Business plugin keeps these apart so that the owner answers each one separately. The first question, about staging coded bills as unpaid bills, is called the coding gate. The second, about paying named bills, is called the payment gate. Both gates are defined in the Payment Run reference of the plugin's ap-processor skill.